# Same default, different advice: Claude Opus 4.7 and Claude Opus 5

Claude Opus 4.7 and Claude Opus 5 both run at `high` when a Messages API request leaves out `output_config.effort`, the setting for how many tokens the model spends. The advice built around that shared default is not the same.

On Claude Opus 4.7, `high` lies below the recommended start for coding and agentic use cases, which is `xhigh`. A coding agent reaches that level only by asking for it, and the value passed overrides the default. Claude Opus 4.8 behaves likewise. In Python:

```python
client = anthropic.Anthropic()

response = client.messages.create(
    model="claude-opus-4-7",
    max_tokens=4096,
    messages=[{"role": "user", "content": "Review this plan for splitting a billing module."}],
    output_config={"effort": "high"},
)
```

Here `"high"` repeats the default. An agent run would send `"xhigh"` with a much larger `max_tokens`. For most intelligence-sensitive workloads, Claude Opus 4.7 treats `high` as the minimum. `medium` is for cost-sensitive workloads, and `max` waits until evals show measurable headroom at `xhigh`.

On Claude Opus 5, which supports all five levels, `high` is both the default and the recommended start. `xhigh` is a step up for demanding coding and agentic work, and `max` is for a task that justifies unconstrained token spending. The lower levels have a larger role: `low` and `medium` are the primary control for token cost and response time, to be used liberally wherever evals show that quality holds.

A team that moves from Claude Opus 4.7 to Claude Opus 5 should not assume that its `xhigh` setting still fits. Settings carried over from an earlier model call for a fresh effort sweep on the team's evals.